The advisor tool on the Claude Platform works alongside an agent's existing tools. Anthropic, which introduced it in beta on April 9, 2026 to let Sonnet or Haiku consult Opus for guidance, describes it as just another entry in a Messages API request. As a result, an agent can search the web, execute code and consult Opus in the same loop. Anthropic's example marks where the other tools go:

```python
tools=[
    {
        "type": "advisor_20260301",
        "name": "advisor",
        "model": "claude-opus-4-6",
        "max_uses": 3,
    },
    # ... your other tools
],
```